A climbing gym's developer draws her agents on a whiteboard before a model upgrade. A route-grading agent is listed by a training-plan agent, which runs on a weekly timer and is also fixed to a specific version in the mobile backend. She wants to know how far one upgrade spreads.

Each update to an agent in Claude Managed Agents (beta) gives it a new agent version, and three things keep the old one: version pins, scheduled deployments, and other agents that list the agent. Each must be moved to the new version.

The work cascades. Pointing the training-plan agent's list at the new route-grading version is itself an update, so the training-plan agent gets a new version too. Its weekly scheduled deployment must then move, and the backend must pin the new version. Any agent that listed the training-plan agent would need updating next.